# Decision Guide: Controlling Tool Use in an MCP Sampling Request

**Should the project use sampling at all?** Sampling, the Model Context Protocol (MCP) feature that lets servers request model completions via clients, is deprecated as of protocol version `2026-07-28`. A new implementation SHOULD NOT adopt it. An existing one SHOULD migrate to integrating directly with LLM provider APIs, and the choices below apply until it does.

**Must, may or must not the model call a tool?** A server answers this with `CreateMessageRequest.params.toolChoice`.

| Need | Setting | Effect |
|---|---|---|
| Leave the decision to the model | `{mode: "auto"}` | The model decides whether to use tools. This is the default. |
| Guarantee a tool call | `{mode: "required"}` | The model MUST use at least one tool before completing. |
| Rule out tool calls | `{mode: "none"}` | The model MUST NOT use any tools. |

A server that caps its tool loop can pass `toolChoice: {mode: "none"}` on the last iteration to force a final result.

**Can several calls come back at once?** Yes. MCP lets a model request multiple tool uses in parallel, and they are returned as an array of `ToolUseContent` blocks. The major provider APIs support this: Claude handles parallel tool use natively, Gemini handles parallel function calls natively, and OpenAI supports parallel tool calls.

**Can a server turn parallel calls off?** The core MCP specification provides no such control. OpenAI's API has `parallel_tool_calls: false` for that purpose, and an implementation that wraps a provider able to disable parallel tool use MAY expose the option as an extension. A server written against the core specification therefore needs to handle an array of tool uses.